**Tutorial: a terminal chat loop on a message thread in Python**

This program chats with `claude-sonnet-5-6` through message threads, the beta Messages API feature that keeps a conversation on the server for a short time so later turns send only new messages.

```python
import anthropic

client = anthropic.Anthropic()

chat = client.beta.messages.thread(
    model="claude-sonnet-5-6",
    max_tokens=1024,
    system="You help gardeners plan vegetable beds.",
    cache_control={"type": "ephemeral"},
)

while True:
    reply = chat.send({"role": "user", "content": input("> ")})
    for block in reply.content:
        if block.type == "text":
            print(block.text)
```

The call to `client.beta.messages.thread(...)` accepts the same fields as a Messages request and returns a helper object. Nothing goes over the network yet. The first `chat.send(...)` creates the thread with the full conversation, and every later one continues it with the new message alone. There is no `betas` argument because the helper attaches the beta header.

The `cache_control` line is optional. With it, each turn asks for prompt caching. If you delete it, the loop still sends only new messages, but caching happens only where you place cache breakpoints yourself.

A user might walk away for a long while, and the loop has no expiry timer, nor does it need one. Threads are best-effort, and the intended pattern is to send the continue request and replay the full conversation if `thread_not_found` comes back. The helper does that replay from its own copy.

That copy lives in memory for as long as `chat` exists and is saved nowhere else. Quitting the program loses it. To resume a conversation in a later process, have your application store the messages itself.